Multiagent orchestration in Claude Managed Agents is the feature for building an orchestrator on the Claude Platform. An orchestrator is an agent that runs the main loop and delegates bulk work to other agents. The developer configures the orchestrator agent along with the subagents that it is able to call. Each of these agents has its own model, so a frontier model can plan and synthesize while lower-cost models handle the subtasks.